Subscribers to a word-of-the-day app get a short story each morning, plus a themed web page at the end of the month. The developer used to turn up the randomness of each request so that nothing felt repeated, and now wants to move to Claude Sonnet 5.

That dial was `temperature`, and Claude Sonnet 5 answers any request that sets it with a 400 error, as it does for `top_p` and `top_k`. Variety has to come from prompting. For the stories, instructions in the system prompt guide tone and variety:

```text
Vary the setting, narrator and mood of each story. Keep the tone playful.
```

The monthly page is design work, which has its own recommended technique. Asking Claude Sonnet 5 to propose several visual options before it builds anything is the recommended way to get meaningfully different design directions across runs.